**A long report generator with conflicting recipes**

A developer building a market-research report generator has one routine for continuing after a tool loop stops, another for server tools, and a third for threads. Each was copied from that feature's own instructions. She now wants long turns to pick up where they stopped, and she wonders which routine still applies.

Resumable Messages, a beta feature of the Claude API, covers this goal: a turn can pause and then be resumed with a token. She enables it with the `resumption-2026-10-08` beta header. In the SDK, the `resumption` parameter is accepted by the beta Messages methods, so her calls go through those:

```json
"resumption": { "type": "enabled" }
```

Once a request enables the feature, its rules for SDK helpers, tools and message threads take precedence. They replace the steps that each other feature gives for the same stop, so she rewrites her three routines to follow the Resumable Messages rules.